A Claude organization data export is delivered by email. After the export has been processed, the Team or Enterprise Primary Owner who requested it receives a download link, sent to the address associated with their account. Generating the export can involve a small delay, so the message may not arrive the moment "Export Data" is clicked.